**Q: To trim spend, we let Claude Haiku 5.5 handle a few easy turns in the middle of a Claude Sonnet 5.6 session. Does Haiku see what Sonnet reasoned, and is that reasoning gone afterward?**

Claude Haiku 5.5 doesn't see it, but it isn't lost. The reasoning in Claude Sonnet 5.6's thinking blocks carries over to only one other model, Claude Opus 5.6. For the turns that Claude Haiku 5.5 handles, the Messages API drops those blocks and doesn't bill for them.

Once the session returns to Claude Sonnet 5.6, that model reads its own thinking blocks again. Keep sending the full conversation history, thinking blocks included, through each switch. If the second model needs Claude Sonnet 5.6's reasoning, that model has to be Claude Opus 5.6.